**What `order_by=updated_at` polling picks up**

`order_by=updated_at` supports incremental polling on the Claude API compliance endpoint `GET /v1/compliance/apps/chats`, in org-wide queries that omit `user_ids[]`. A chat that was already returned shows up again after any of these events:

- It receives a new message.
- It is moved into or out of a project.
- It is deleted in claude.ai.

Other edits carry no such guarantee. A renamed chat, for instance, may not be returned again.